A custom GitHub App can take the place of the official Claude app when running Claude Code Action, giving its owner complete control over permissions and access. The action's setup guide lists three situations where one may be wanted: more restrictive permissions than the official app are needed, organization policies block installing third-party apps, or the setup uses AWS Bedrock or Google Vertex AI.